**Q: Is per-message `effort` only for the big models? I'd like it on Claude Haiku 5.5, on Claude Models on Google Cloud (Anthropic managed).**

Claude Haiku 5.5 is covered. Per-message `effort`, set through a system message's `output_config`, is a beta feature on Claude Models on Google Cloud (Anthropic managed) for these models:

- Claude Opus 5, Claude Opus 5.5 and Claude Opus 5.6
- Claude Sonnet 5.5 and Claude Sonnet 5.6
- Claude Haiku 5.5
- Claude Fable 5.1 and Claude Fable 5.2
- Claude Mythos 5.1 and Claude Mythos 5.2

The feature's beta name is `mid-conversation-output-config-2026-07-01`. On Claude Haiku 5.5 it works with thinking on only, and setting thinking to `disabled` returns a 400.